Running custom Playwright scripts, generating PDFs and capturing screenshots are among the browser tasks that Claude can perform through one Microsoft plugin in the Claude marketplace. Uploading files, dealing with browser dialogs, completing forms, clicking page elements and opening URLs are on the same list. All eight are given as key capabilities in the marketplace listing for Playwright MCP, a browser automation and end-to-end testing server.